**Q: I set `CLAUDE_CODE_DISABLE_NONESSENTIAL_TRAFFIC` ages ago and forgot about it. Now that I want to drive a Claude Code session from my phone, I get "Remote Control requires feature-flag evaluation" and it names that variable. What do I do?**

Unset it. Three variables get this same fix when the Remote Control error names them: `CLAUDE_CODE_DISABLE_NONESSENTIAL_TRAFFIC`, `CLAUDE_CODE_DISABLE_FEATURE_FLAGS`, and `DISABLE_GROWTHBOOK`. Each one turns off feature-flag evaluation, which Remote Control requires. The variable has to go from wherever it's set, and there are two places to look. One is your shell environment, and the other is the `env` block of a Claude Code `settings.json` file. Since you set it long ago, check both.